# Workflow runs are read from events, not fetched

Claude Managed Agents (beta, header `managed-agents-2026-04-01`) lets an agent write a workflow, a program that runs many agents and combines what they return. One execution of that program is a workflow run. A developer who looks for a "list runs" call will not find one, because no endpoint lists runs. The session's events are the record, and a client computes each run's state from them.

Six event types carry the information, in two groups.

| Question | Event types |
| --- | --- |
| What state is the run in? | `workflow_run.created`, `workflow_run.status_running`, `workflow_run.status_idle`, `workflow_run.status_ended` |
| How far has it progressed through its phases? | `workflow_run.phase_started`, `workflow_run.phase_ended` |

Two cautions apply to the first group. When a run has been created but has no status event so far, it has not begun running. And when a run paused after a `user.interrupt`, the events might still present it as running.

There are two ways to read events, and they cover different spans of time. The session's event stream is live only: a connection delivers what is emitted after it opens and never replays earlier events. Listing the session's past events covers history. A client that was disconnected for ten minutes therefore cannot catch up by reopening the stream. It has to list events, narrowed with a `types` filter that holds one entry for each event type it wants. The filter is spelled `types[]` in curl, `--type` in the CLI, and `Types` in the C# and Go SDKs.

A client that shows both state and progress passes all six types from the table in that filter.